`fileSuggestion` and `CLAUDE_CODE_SHELL` were both added in Claude Code 2.0.65 on December 11, 2025. The `fileSuggestion` setting let users supply custom commands for `@` file search. The `CLAUDE_CODE_SHELL` environment variable overrode Claude Code's automatic shell detection, which helped when a user's login shell differed from the shell they actually worked in.